The hiring-review skill in Anthropic's employment-legal plugin (anthropics/claude-for-legal) tells Claude to check an offer letter for at-will language, which says employment can end without cause or notice, only if the jurisdiction is the US. Outside the US, Claude is to check other things instead: the notice period and whether it meets the statutory minimum, the written-statement particulars the jurisdiction requires, probation period terms and their compliance with local rules, and any jurisdiction-specific mandatory clauses.